For a film festival's scheduling bot, a developer is writing a log parser and needs to know what a failed function lookup looks like. The bot calls `claude-opus-5-5` through the Claude API with the regex variant of the tool search tool, the server-side tool through which Claude finds definitions by pattern. When a search fails during execution, the HTTP status is still 200 and the body contains this JSON block:

```json
{
  "type": "tool_search_tool_result",
  "tool_use_id": "srvtoolu_01ABC123",
  "content": {
    "type": "tool_search_tool_result_error",
    "error_code": "invalid_tool_input",
    "error_message": "Invalid regular expression pattern: missing ) at position 1"
  }
}
```

The outer `type` is the same as for a successful search, so the parser has to read `content.type`: `tool_search_tool_result_error` marks a failure, and `tool_search_tool_search_result` marks results. `tool_use_id` ties the block to the `server_tool_use` call, `error_code` gives the category, and `error_message` supplies readable detail, here an unclosed parenthesis.